**Tidied my request code and now the build fails**

*I replaced `new List<ContentBlockParam> { ... }` with square brackets to shorten a Claude API call, and the compiler reports CS9174. Should I strip the brackets everywhere?*

Only on the message's `Content`. In the Anthropic C# SDK, assigning a bare `[...]` collection expression there causes CS9174, so restore the explicit list. The `Messages` property of `MessageCreateParams` does accept the bracket syntax and can stay:

```csharp
var response = await client.Messages.Create(new MessageCreateParams
{
    Model = "claude-opus-5-6",
    MaxTokens = 1024,
    Messages =
    [
        new UserMessageParam
        {
            Content = new List<ContentBlockParam>
            {
                new ImageBlockParam { Source = new UrlImageSource { Url = "https://example.com/chart.jpg" } },
                new TextBlockParam { Text = "Describe this chart." },
            },
        },
    ],
});
```

Here `client` is an `AnthropicClient`, and `List<T>` needs `using System.Collections.Generic;`.